**Claude Code Base Action: Docker and `act`**

The contributing guide for Claude Code Base Action, the GitHub Action that runs Claude Code in GitHub Actions workflows, covers Docker among its common issues. It says to make sure Docker is running before using `act`, the nektos/act tool that the project's local test script installs. A contributor can check whether Docker is running with this command:

```bash
docker ps
```